**Q: Am I right that command channel messages in the Zoom Video SDK for Web can't reach someone who is in a different session?**

You are right. The command channel, the Zoom Video SDK for Web's feature for custom signaling between participants, is session-scoped. It does not span different sessions, so the sender and the receiver must both be in the same session. If one participant has joined session A and another has joined session B, the command channel will not connect them.

The Zoom plugin's video-sdk/web skill, in Anthropic's knowledge-work-plugins repository, records this as the key learning "Command Channel is Session-Scoped". It also notes that `getCommandClient()`, the method for reaching the channel, must be called after `client.join()`.